**The `type` field in the TypeScript Claude Agent SDK**

`type` is the string field that identifies messages from `@anthropic-ai/claude-agent-sdk`, with values such as `"assistant"` and `"result"`. Content blocks have a `type` of their own: a `"text"` block is read through `block.text`, and a `"tool_use"` block through `block.name`. An assistant message keeps its blocks at `message.message.content`.

```typescript
import { query } from "@anthropic-ai/claude-agent-sdk";

for await (const message of query({ prompt: "Summarize this project" })) {
  if (message.type === "assistant") {
    for (const block of message.message.content) {
      if (block.type === "text") {
        console.log(`Claude: ${block.text}`);
      } else if (block.type === "tool_use") {
        console.log(`Tool call: ${block.name}`);
      }
    }
  }
}
```